The Message Batches API on the Claude API runs groups of Messages API requests asynchronously, and its timing is described by two numbers. Most batches complete within 1 hour. The maximum processing time for a batch is 24 hours. The first figure describes the typical case, and the second is the upper bound on how long processing lasts.